**Our Claude agent gathers facts from across the web and fills in long tables. Does any benchmark in Anthropic's effort measurements resemble that job?**

WideSearch is a close match. It comes from "WideSearch: Benchmarking Agentic Broad Info-Seeking" (Wong et al., 2025, arXiv:2508.07999) and consists of broad web-research tasks. The grade depends on how complete and how accurate the resulting many-row table is. For its effort measurements in "Optimizing for cost and intelligence," Anthropic used 200 WideSearch problems with 3 runs per configuration, run August 1 to 2, 2026. Those runs feed the Claude Fable 5 effort comparison. Use the results as a starting point and confirm them on your agent's own tables.